Farmers text a crop-advice bot and get back two or three sentences, so the developer set a small output limit long ago. Now that season-long threads will be condensed automatically, that number deserves another look.

On a Messages API request that uses threshold compaction (beta, `compact-2026-01-12` header), `max_tokens` limits the summary of older context as well as the reply. A value sized for a text message leaves no room for a long summary. Anthropic's compaction examples use 16000, as in this Python call:

```python
response = client.beta.messages.create(
    betas=["compact-2026-01-12"],
    model="claude-opus-5-6",
    # Also caps the summary, so leave room for a long one
    max_tokens=16000,
    messages=messages,
    context_management={"edits": [{"type": "compact_20260112"}]},
)
```

Without a `trigger`, this edit starts compaction at 150,000 input tokens by default. Size `max_tokens` for the summary of that much conversation.